**Q: Summary indexing means throwing away the document chunks and embedding only the summaries, right?**

No, at least not in the Claude Cookbook retrieval augmented generation (RAG) guide from July 2, 2024. Summary indexing is Level 2 of that guide, and it keeps the original content. Instead of embedding each chunk (a piece of a document) directly on its own, the pipeline first has Claude write a concise summary of the chunk. That summary is then embedded together with the original content, so the resulting vector reflects both. The guide's Python code generates the summaries with `claude-haiku-5-5` and creates the embeddings through the Voyage AI API. Level 1 is the basic pipeline without summaries, and Level 3 adds re-ranking with Claude on top of summary indexing.